Who manages a member's account and data when an organization uses Claude on a Team or Enterprise plan? On these plans, together known as Claude for Work, management of the account and of all its associated data sits with a role that the organization designates. That role is called the Primary Owner, and it can also remove a member's access to the account if necessary.